**Opting in to Datadog operational metrics when self-hosting Claude Code sessions**

Datadog operational metrics are off by default when Claude Code cloud sessions run in a self-hosted environment (a public beta for Team and Enterprise plans). An operator who wants them has to opt in on the self-hosted runner, the process that executes sessions on the operator's hosts. The variable that does this is `CLAUDE_CODE_BYOC_ENABLE_DATADOG=1`. The other telemetry controls that apply to these sessions are general Claude Code controls; this is the only one particular to self-hosted environments.